`memory_store.json` is the file where the Agent SDK workshop's guided demo, a Python company-briefing agent built on the Claude Agent SDK, keeps the memories it saves at Stage 3 (`ENABLE_MEMORY = True`). Its contents persist through terminal restarts, and opening it shows the raw store. There are two ways to reset the memories: delete the file, or run the workshop's reset command.

```bash
./workshop reset
```